Suppose an agent in a Claude Managed Agents session receives a report from a helper and wants to ask it another question. That is possible when the helper's session thread is still available, and such a thread remains so until you archive it. Developers can list and stream the thread too, and the agent that handed out the task decides the next step. This behavior describes subagents, part of the multiagent orchestration beta.